**I've got prompt caching on, so loading hundreds of tool definitions my agent rarely touches is basically free, isn't it?**

It isn't. Unused definitions still add cost when caching is on. Anthropic measured this on a 20-issue triage job on Claude Sonnet 5 with prompt caching enabled. The agent had its own two tools plus real definitions from public MCP servers, for totals of 7, 17, 52, 102, 252, or 502 tools.

With every definition loaded, a run cost $0.55 at 7 tools and $1.02 at 502 tools, nearly double, as the mean of three runs at list prices. No run called any of the added tools. Marking those tools `defer_loading` behind tool search held the cost at $0.55 to $0.56.